# One date, four outcomes: February 19, 2026 on the Claude Platform

February 19, 2026 is a useful date to study because it brought one launch and three model lifecycle changes, each with a different scope.

| Subject | What happened | Recommended model |
|---|---|---|
| Claude Sonnet 3.7 (`claude-3-7-sonnet-20250219`) | Retired, with an error on all requests | Claude Sonnet 4.6 |
| Claude Haiku 3.5 (`claude-3-5-haiku-20241022`) | Retired, with an error on the Claude API | Claude Haiku 4.5 |
| Claude Haiku 3 (`claude-3-haiku-20240307`) | Deprecated, with retirement scheduled for April 20, 2026 | Claude Haiku 4.5 |

The two Haiku rows are easy to confuse. The higher-numbered model, Claude Haiku 3.5, was the one that stopped answering on the Claude API that day, although it remained available on Amazon Bedrock and Google Cloud. Claude Haiku 3 received only a deprecation announcement and a future retirement date. For the two retired models, Claude Sonnet 3.7 and Claude Haiku 3.5, researchers could request ongoing access through the External Researcher Access Program.

The launch was automatic caching for the Messages API. A developer added one `cache_control` field to the request body, and the system cached the last cacheable block on its own. As the conversation grew, the cache point moved forward, which removed the need to manage breakpoints by hand. Existing block-level cache control kept working alongside it for fine-grained optimization.

Automatic caching also had a platform scope. At launch it was available on the Claude API and Microsoft Foundry. Those platforms do not overlap with the two where Claude Haiku 3.5 remained available, Amazon Bedrock and Google Cloud.